An ML researcher inspecting a wrong answer in the desk_agent eval, from Anthropic's claude-cookbooks repository, finds that old unrepaired damage was deducted once when valuing the car and again at the end. He wants to confirm the second deduction is the mistake.

It is. Step 9.5 of the invented Acme Insurance manual builds the vehicle's value, which it calls ACV, from three parts: the market valuation, plus unscheduled aftermarket equipment with receipts (at most $1,000), minus 50% of the estimated cost of prior unrepaired damage. With a $12,000 valuation, $1,400 of receipted unscheduled equipment and $800 of prior damage, ACV is $12,000 + $1,000 − $400, or $12,600. The manual warns that prior damage is already inside ACV and must not be subtracted again, so the $400 comes off exactly once.